**Adding inventory lookups to a garden-center assistant**

For months, a garden center's assistant answered plant-care questions with Claude reasoning before each reply. Now the owner wants it to check live stock and delivery slots too. The developer wonders whether calling those store functions means giving up the reasoning.

It does not: on the Claude API, thinking works together with tool use. A tool loop, in which Claude calls a tool such as the stock check and continues with the result, has thinking rules of its own. The developer needs answers in four areas before shipping:

- which blocks to send back to the API during the loop
- how changes made during a turn are treated
- how tool choice works alongside thinking
- where thinking appears in the loop

Anthropic gathers these rules in the Thinking with tool use reference, and the loop code should be checked against each one.